The Qodo Skills plugin for Claude Code accepts two phrases for enforcing a team's coding standards. The user says either one before writing or modifying code:

```
get qodo rules
load coding rules
```

Timing is part of the instruction: the phrase comes first and the coding work follows. Within the plugin, `get-qodo-rules` is the skill that fetches a team's standards from the Qodo API.